**The workflow-breakdown prompt from AI Fluency for Scientists**

AI Fluency for Scientists (beta), a Claude Academy course, supplies a prompt for having Claude break a repeated workflow into steps. The bracketed part is replaced with the learner's own workflow.

```
Here is a workflow I repeat: [your workflow]

Ask me up to five questions about how I do it. Then break it down into steps. Be extremely specific and granular in your steps. Answer in a table: the step, its inputs, its process, its outputs, and how I would check that the step went right.
```